After a deployment, Luis isn't sure which version of his team's Model Context Protocol (MCP) server is answering, or whether what it publishes about itself still matches how it behaves. He has been comparing deploy logs by eye.

The Info tab of the MCP Inspector's TUI client, the Inspector's terminal interface, answers both questions. Pressing `i` shows:

- the server configuration, with credential headers and URL query tokens masked;
- the server's name, version, and instructions;
- the roots the client advertises, which `e` edits while the Info pane is focused.

For a connected HTTP or SSE server, the tab also shows the server's Server Card: its source, the trust of each `extensionsInfo` entry, and every difference between the card and the live connection. Luis reads the version, checks the listed differences, and presses `c` in the focused Info pane to refresh the card.